A long data import is under way, and the person who started it wants a status check, then changes plans and wants it stopped. Neither request has to wait until the agent's scripts and tool calls close. A client that has a session and answers its tool calls can message the agent, request a report, stop work early, or reconnect while calls run. These controls belong to sessions with async tools in Claude Managed Agents, which is in beta under the `managed-agents-2026-04-01` header.